# Making sense of an inherited Claude Approvals policy

When a teammate moved to another group, Dmitri, a platform administrator, inherited a Claude Approvals policy file. He can't tell what several of its rules do, and he has been editing lines by trial and error.

Claude Code has a bundled skill for this work: `/claude-approvals [what to change or explain]`. It edits, explains, or tunes a Claude Approvals policy file or classifier. The text after the command name says what he wants, so he can begin by asking for an explanation:

```
/claude-approvals explain what each rule in our policy file does
```

Once he understands the file, he runs the skill again and describes the change to make.

Two conditions apply. The skill requires Claude Code v2.1.331 or later, and it requires feature-flag fetching. Dmitri confirms both if the skill isn't available in his session.